**First week on AWS. I need Claude Opus 4.7 through Amazon Bedrock, and the name I have is `claude-opus-4-7`. What does Bedrock call it?**

Its base model ID on Bedrock is `anthropic.claude-opus-4-7`. Dateless Claude models, meaning the 4.6 generation and later, follow this pattern on Bedrock:

```text
anthropic.claude-{name}-{major}[-{minor}]
```

Major-version releases skip the minor part, so Claude Opus 5 is `anthropic.claude-opus-5` and Claude Sonnet 5 is `anthropic.claude-sonnet-5`. One model breaks the pattern: Claude Opus 4.6 keeps a suffix, as `anthropic.claude-opus-4-6-v1`.

If you use the `bedrock-runtime` endpoint, pass an inference profile ID, which is the base ID with a prefix like `global.` or `us.` in front. Look up which prefixes apply to your particular model.